**Q: Project tag keys list only gives me 20. Max page size?**

The maximum is `1000`. On the List Project Tag Keys endpoint of the Claude Admin API, the optional `limit` query parameter sets the number of tag keys returned per page. It defaults to `20`, which is what you're seeing, and it accepts values from `1` to `1000`. For the largest page, send:

```
GET /v1/organizations/apps/project_tag_keys?limit=1000
```

If more keys remain, the response's `next_page` field holds a cursor that you pass as `page` on the next request. The Admin API for project tags is in beta for eligible Claude Enterprise organizations, so the request also needs the header `anthropic-beta: ce-project-tags-2026-10-09`.